**Query embedding in a RAG pipeline**

The query embedding is the numerical vector that represents a user's question in a retrieval-augmented generation (RAG) pipeline for Claude. It is produced by running the query through the same embedding model that was used for the document chunks. Like the chunk embeddings, it is normalized (scaled to a magnitude of 1.0) before comparison with the stored embeddings. With an imaginary two-number model, a query embedded as [0.1, 0.89] becomes [0.112, 0.993] after normalization.